"Upstream", "routed MCP server" and "tunneled MCP server" are alternative names for an upstream MCP server in Claude Platform's MCP tunnels (research preview). Each refers to an MCP server in your private network that receives traffic from the proxy, the Anthropic routing container you run. Every upstream is exposed as a single subdomain under your tunnel domain. The proxy reads the hostname of an incoming request to decide which upstream gets it.